**A Claude model offered in one AWS region and absent in another**

Anthropic model availability on Amazon Bedrock varies by region, so a Claude model seen in one region may not be offered in the next. AWS's documentation on model availability by region carries the latest information, which makes it worth reading when picking a region. Subscribing to Anthropic models is a separate matter, handled through an access request. You make that request in the AWS Console, under Bedrock, on the Model Access page.